Workspace Admin alone does not permit adding a service account to a Claude Platform workspace. The person adding it must be an organization admin, or an organization developer who is also Workspace Admin in that workspace. The action is **Add to workspace**, found in the account's menu or on the account's own page under Service accounts in the Claude Console (`platform.claude.com/keys/service-accounts`). Filtering that list by workspace shows the accounts in a single workspace.